Attaching External Storage to a workspace through the Anthropic Terraform provider is done with `inference_data_privacy`. That addition is what separates the provider's two workspace types, and it belongs to `anthropic_beta_workspace` rather than `anthropic_workspace`. The provider's documentation gives a rule for choosing between them: "Manage a workspace with one of the two types, not both."